Hana's nightly script looks up an environment through the Claude API, and one morning it logs only "400". Her handler records the status number and discards the body, so she cannot tell which problem occurred.

The body holds the distinguishing value. The beta Get Environment endpoint (`GET /v1/environments/{environment_id}`) has two specific error codes, `claude_code_key_creator_not_member` and `organization_on_hold`. Both come with HTTP status 400, so the status alone does not separate them. Each appears as the value of `error.details.error_code` in the response body.

Hana changes her handler to parse the body, read `error.details.error_code` and log it. She keeps a fallback branch too, because this method, like any other in the Claude API, can also return the general HTTP errors.